A business case for Claude Code that holds up under scrutiny can be built from data produced by the Claude apps gateway, according to an on-demand webinar on claude.com. In that session the gateway is set up on Google Cloud to govern two things, spend and access, and its data then becomes the material for the business case. Both the configuration and the use of the data appear in "How to control costs and show ROI for Claude Code on Google Cloud".